Grace, a recent graduate studying for the bar, notices that her practice questions keep landing on the subjects she struggles with most. She wonders whether the question mix is stuck.

The repetition is deliberate. Grace is using the law-student plugin from Anthropic's claude-for-legal repository, where bar prep targets the weak subjects recorded in the student's profile and keeps coming back to them. That profile is this file:

```
~/.claude/plugins/config/claude-for-legal/law-student/CLAUDE.md
```

The plugin's `/law-student:bar-prep-questions` skill produces bar prep questions in MBE or essay form. Grace should expect the subjects recorded as weak in her profile to reappear in her bar prep. If the list no longer reflects where she struggles, she can update the profile by re-running setup, editing the file directly, or telling a skill to record a new position.